**The plan mode workflow in Claude Code**

The plan mode workflow has three stages. First, with Claude Code in plan mode (Shift+Tab pressed twice), ask for a plan and rule out edits:

```
Plan how you'd add rate limiting to the public API. Don't change anything yet.
```

Second, review the plan that Claude returns and adjust it in conversation. Third, switch modes and tell Claude to "do step 1." The sequence is meant for tasks that touch more than a couple of files.